The Read tool in Claude Code returns PNG, JPEG, GIF, and WebP files as visual content that Claude can see. It refuses any image file larger than 128 MB. For a large screenshot, Claude may receive a downscaled version, which can hide fine detail. When that happens, ask Claude to crop the region you care about, for example with ImageMagick through the Bash tool, and then read the cropped image.